Before giving up a phone number that receives Claude sign-in codes, move two-step verification by text message to the new number while the old one can still get texts. The switch is confirmed with a six-digit code sent to the new number. In a web browser, go to claude.ai, open Settings > Account, and in the Two-step verification section click "Change" next to Text message codes. Supply the new number, click "Text me a code," enter the code, and finish with "Confirm." Claude allows this only shortly after a sign-in.